A response file is how you answer a Safety Case in Enterprise Frontier Safeguards (EFS, beta), and Anthropic might not read it if the workspace's customer-owned Amazon S3 bucket has already been changed or removed. The safe sequence has three parts. Respond to each of the workspace's open Safety Cases, wait for them to close, and only then change or remove the bucket.